`BetaFallbackState` is the companion object to `RefusalFallbackMiddleware`, the Anthropic PHP SDK class that retries refused `->beta->messages` calls on a fallback model from the client side. Create one instance per conversation and pass it under the `fallbackState` key of `requestOptions`.

```php
use Anthropic\Lib\Middleware\BetaFallbackState;

$state = new BetaFallbackState();
// pass requestOptions: ['fallbackState' => $state]
```